An intern at a digital asset fund could identify only about half of the wallets on his list. The remaining rows have no name, a few cells carry stray spaces, and some hold two categories at once. He asks whether the file needs cleaning before it goes into TRES Finance.

The validation step of `tres-import-contacts`, a skill in the TRES Finance plugin for Claude Code, covers each of these cases. A row whose Contact Name is blank or missing is skipped, on the reasoning that the user hasn't identified that address yet. A row with a blank or missing Contact Address is skipped as well, since there is nothing to label. Whitespace is trimmed from name, address and tag values. A Contact Tag containing commas, such as `Exchange, Custodian`, is split into several tags, each is trimmed, and empty strings are removed.